Clients, along with any workers that you launched on your own, must be stopped before a backup is loaded in self-hosted Claude Managed Agents. The load then goes somewhere separate, leaving the current database safe if it fails. That separate target starts out reachable by any PostgreSQL role, which could read live session text, until you reapply existing `CONNECT` restrictions and default privileges. Do so immediately after creation. The target carries the suffix `_restored`.